**Telling that a Claude Code login ran out of time**

A saved claude.ai login can stop working because its time limit has been reached. Starting with v2.1.318, Claude Code names that reason in its error text. Both the message that tells you to run `/login` and the one printed in non-interactive mode, meaning commands run with the `-p` flag, change from their usual expired-login wording in that case. The words to look for are `reached its time limit`.